**Migrating beta user profile code, and a type mismatch to avoid**

A request that passes `user-profiles-2026-09-04` or `user-profiles-2026-08-18` as its beta value receives user profiles in an older format, one that the types in Anthropic TypeScript SDK 1.18.0 do not match. Code written for the newer format reads the onboarding time from `external_user_details.onboarded_at`, the external reference from `external_user_details.reference_id`, and uses `programs`. Those three fields took the place of `external_user_onboarded_at`, `external_id` and `trust_grants` respectively, which the 2026-12-07 release dropped from beta user profiles together with the `trust_grants` type.